A header value that appears nowhere in your code can still strip `enforcement_status` and `enforcement_actions` from Claude Platform user profile responses. Some SDK and CLI releases put a user profiles beta into `anthropic-beta` automatically when you call through the beta namespace. Dropping the beta segment from the call avoids this. Python code uses `client.user_profiles` rather than `client.beta.user_profiles`, and TypeScript uses `client.userProfiles` rather than `client.beta.userProfiles`. C# and Go use `client.UserProfiles` in place of `client.Beta.UserProfiles`. On the command line, `ant user-profiles` takes over from `ant beta:user-profiles`.